Numbers move and formats stay put: that is the effect of one change between Claude Haiku 4.5 and Claude Haiku 5.5. A dashboard that tracks tokens per request, or a limit set in tokens, will read differently after the upgrade, while request and response shape is independent of this change. The change in question is the newer tokenizer in Claude Haiku 5.5, under which identical text yields approximately 30 percent more tokens, with the exact amount depending on the content.